The Legal plugin for Claude can be given richer context by connecting it to tools that a legal team already uses. Its marketplace listing names three kinds: document management, chat and project tracking tools. The connection is made via MCP (Model Context Protocol). This is separate from the playbook, which is configured in a local settings file.